**Q: Bash tool vs. code execution tool in the Messages API: what's the difference? Also curious how much work the memory tool is to wire up.**

With the bash tool, Claude requests shell commands, and they run in a bash session that keeps its state from one command to the next. The code execution tool lets Claude run Python and Bash code in a sandboxed container. For files, there is also the text editor tool, an Anthropic-defined tool for viewing, creating and editing text files.

The memory tool lets Claude store and read information across conversations in a directory of memory files. Its SDK helpers take care of the tool's interface and the tool-use loop, which leaves your code to supply only the storage.